**Q: What does the Prisma plugin's listing say about security and compliance? I recall OAuth being mentioned along with a few standards, but I can't remember which.**

OAuth is indeed mentioned, along with four named standards. The listing for the Prisma plugin in the Claude plugin marketplace says that the Prisma MCP integration, which connects Claude Code to Prisma Postgres databases, supports enterprise-grade security with OAuth. It also states that the integration is compliant with GDPR, HIPAA, ISO 27001 and SOC 2. Both the description "enterprise-grade security" and the compliance statement are claims made by the marketplace listing itself, so they should be attributed to that listing when repeated.